**After `stop_reason: "end_turn"` I've always needed real user text to continue. Must I make up a filler sentence to deliver a slow tool's outcome?**

You don't need filler. With async tools on the Messages API, Claude can end its turn while a call that you answered with `status: "running"` is still in progress. The late result can then be the whole `user` message:

```json
{
  "role": "user",
  "content": [
    { "type": "tool_result", "tool_use_id": "toolu_01", "content": "Job 8: training run finished." }
  ]
}
```

Two situations differ. This doesn't hold if the response that ended the turn was empty. And a response containing a server tool call or an MCP connector call with no result yet is a separate case that has its own rules.